An operations engineer has connected outside services to Claude Code through MCP servers, which are external integrations. She keeps missing the moments when one of their tools stops to ask her something, and she would also like a sound once a sign-in goes through.

Claude Code Notification hooks run a command when a notification is sent, and a matcher chooses which type sets them off. According to the hooks reference of the claude-automation-recommender skill (claude-code-setup plugin), `elicitation_dialog` triggers when an MCP tool needs input, and `auth_success` triggers when authentication succeeds. She adds one entry for each to `.claude/settings.json`:

```json
{
  "hooks": {
    "Notification": [
      {
        "matcher": "elicitation_dialog",
        "hooks": [
          {
            "type": "command",
            "command": "afplay /System/Library/Sounds/Ping.aiff"
          }
        ]
      },
      {
        "matcher": "auth_success",
        "hooks": [
          {
            "type": "command",
            "command": "afplay /System/Library/Sounds/Ping.aiff"
          }
        ]
      }
    ]
  }
}
```